Written long ago for an older Claude model, a fitness-coaching app's system prompt has survived a model upgrade untouched, and the replies run to several paragraphs that users skim on their phones. Two edits to the prompt can lower the Claude API bill with no quality cost in Anthropic's tests.

The first is a prompt audit: reviewing the prompt against the model now running. It saved 14% on both model upgrades Anthropic tested, lost no quality, gained quality on one, and ran faster because of fewer tool rounds.

The second is asking for shorter answers. That saved about 13%, from 39% fewer output tokens, and responses came back faster.

The developer audits the prompt first, adds an instruction for brief replies, and confirms both changes on tasks drawn from production logs with cost recorded beside the score.